**`invalid_grant` after a linked customer repeats the same approval**

You sent a linked customer to approve your OAuth app again, hoping for new tokens, and the code exchange came back with `invalid_grant`. In Linked billing (beta on Claude Platform), that's the expected result when both the connection and the new approval have the scopes `billing:attribution offline_access`. The connection to the customer's Claude organization hasn't changed. New OAuth tokens come only after you unlink the customer and they link once more.